# Review Comments on a Team's Claude Code Configuration

**Comment 1: The same correction keeps appearing in chat.**
Several of you have told Claude, in separate conversations, to stop using npm, and the point has also come up repeatedly in code review. A repeated mistake or a recurring review comment belongs in CLAUDE.md, the persistent context loaded in every conversation, and should not be handled as a one-off correction. Please add:

```markdown
Use pnpm, not npm. Run tests before committing.
```

**Comment 2: `/deploy` gets adjusted by hand on each run.**
The triggers that tell you to add an extension also tell you when to update one. A workflow you keep tweaking manually is a skill that needs another revision. Since a skill is a markdown file containing knowledge, workflows, or instructions, the fix is to edit that file. Skills are the most flexible extension in Claude Code: a person can invoke one by command, as with `/deploy`, or Claude can load one automatically when relevant, and it may run in the current conversation or in an isolated context via a subagent.

**Comment 3: The setup is being rebuilt in a second repository.**
Package it instead. A plugin gathers skills, hooks, subagents, and MCP servers into a single installable unit, which is how Claude Code reuses one setup across multiple repositories. A marketplace can distribute the plugin to others.

**Comment 4: Expect namespaced commands after packaging.**
Plugin skills carry a namespace, as in `/my-plugin:review`. Claude Code names them this way so that multiple plugins can coexist.